**Decision guide: which question to ask Claude with the Brand24 app**

The Brand24 app in Claude answers questions about a brand, its competitors or its campaigns from the user's Brand24 social listening data, which is data about online discussions. Asking takes the place of searching dashboards, exporting reports or going through mentions manually. The app's listing offers four sample questions, and each one fits a different need. The outcomes below are the ones that the listing describes.

**To learn how people feel about the brand:** ask "What's the current sentiment around my brand?" The answer shows how people feel and identifies the topics that drive positive or negative conversations.

**To catch up on a recent period:** ask "Summarize my project from the last 30 days." Claude returns a concise overview of key trends, spikes in mentions, sentiment changes and the most important discussions.

**To see how the brand stands against others:** ask "Compare my brand with competitors." This request analyzes share of voice (a brand's portion of the discussion), sentiment, reach and discussion volume across multiple brands, with no report to build manually.

**To explain a sudden jump in visibility:** ask "What caused this spike in mentions?" The question helps to identify quickly the events behind the increase.

Two of the questions touch the same signal from different sides. The 30-day summary reports spikes in mentions as part of its overview, while the spike question looks for the events that produced one.